**Troubleshooting notes: behavior that differs after updating Claude Code to 2.1.228**

Each of the following observations traces back to a deliberate change in Claude Code 2.1.224 or 2.1.228.

**A file was overwritten although it was never read in the session.** In 2.1.228 the Write tool adopted the rules of the Edit tool. Newer models are permitted to overwrite an existing, unread file, while the read-first requirement stays for older models. The changelog distinguishes the two groups only as "newer" and "older" and names no versions.

**A session keeps spawning subagents past 200.** The cap of 200 subagent spawns per session was dropped in 2.1.224, so a long-running session no longer turns down new agents on that count. Concurrency limits and depth limits still apply.

**A skill synced from claude.ai left its `!` command unexecuted or its `@` file unexpanded.** Version 2.1.228 hardened these skills, and their bodies do neither of those things on your machine. The same hardening explains why a synced skill no longer shadows a local command or an MCP prompt, and why its description appears sanitized and labeled.

**The feedback-survey transcript share covers more data.** Since 2.1.224, and only with your consent, it uploads the last request's model settings along with the transcript: tool definitions, model parameters and the system prompt, which includes the instructions from your `CLAUDE.md`. Redaction of secrets works as it did before. An oversized share loses these fields ahead of anything else.